**Create Bundle Domain (Claude Tag)**

Create Bundle Domain is a beta Claude API endpoint that adds an allow or block entry, a Bundle Domain, to a Claude Tag Bundle. The entry allows or blocks requests in the sessions that can use that Bundle.

```
POST /v1/organizations/claude_tag/bundles/{bundle_id}/domains
```

Its reach has a limit in an Anthropic-hosted environment: there, it does not apply to Claude's fetch tool, and it does not apply to API requests and Git operations on GitHub.